**Can I use file checkpointing together with an external session store in the Claude Agent SDK?**

No. The SDK throws at startup if you enable both on the same run. The checkpointing option is `enableFileCheckpointing` in TypeScript and `enable_file_checkpointing` in Python, and the conflict applies in both languages.

A `SessionStore` adapter, passed as `sessionStore` in TypeScript or `session_store` in Python, mirrors session transcript entries to your own backend. File checkpointing writes its file backups straight to local disk, and the SDK doesn't mirror those backups to the store. For any given run you have to choose: leave file checkpointing off when a store is attached, or leave the store off when you need checkpointing.